A language-learning app builds each request from three pieces: teaching rules common to all learners, the profile and lesson for the current sitting, and the sentence the learner just typed. At present the code joins them in whatever order they load, and the developer wants Claude to reuse as much as possible.

Claude API prompt caching rewards sorting inputs by how often they change, because any change invalidates everything that follows it. Breakpoints, set with `cache_control`, mark where a cacheable prefix ends. The three pieces map onto three positions:

- Content that never changes, such as the teaching rules, belongs early in the prompt, before any breakpoint.
- Content that changes per session, such as the profile and lesson, belongs after that global prefix and is cached per session.
- Content that changes per turn, such as the new sentence, belongs at the end, after the last breakpoint.